A good answer to a prompt asking Claude for an athlete's one-day meal plan should state the day's caloric total, break down the macronutrients, and list meals with exact foods, portions and timing. Defining such requirements helps the model that grades the outputs stay consistent, and it shows you what to aim for when revising the prompt. Claude Academy's course Claude with Google Cloud's Vertex AI refers to these requirements as evaluation criteria.